**I assumed there was one TypeScript client for Claude on Amazon Bedrock, but I'm seeing two class names. Which do I pick?**

The endpoint you call decides it. Both clients come from a single Anthropic package:

```bash
npm install @anthropic-ai/bedrock-sdk
```

`AnthropicBedrockMantle` is the client for Bedrock's `bedrock-mantle` endpoint. `AnthropicBedrock` is the one to use with the `InvokeModel` API on the `bedrock-runtime` endpoint. An application that invokes Claude through `InvokeModel` on `bedrock-runtime` therefore wants `AnthropicBedrock`, while one that targets `bedrock-mantle` wants `AnthropicBedrockMantle`. Claude Platform on AWS is listed as a separate integration in the TypeScript SDK, with a different package, `@anthropic-ai/aws-sdk`, so don't look for its client in the Bedrock package.